**Worked example: scopes for onboarding Zoom Phone users**

Suppose an app adds a group of people to Zoom Phone, gives each one a calling plan, adds a shared access setting and then reads each profile back. The granular OAuth scopes reference in the Zoom plugin (in Anthropic's knowledge-work-plugins repository) supplies the scope for each step. This example uses the `:admin` forms throughout.

First come the new users. Batch adding users takes `phone:write:batch_users`, which is listed only with an `:admin` or `:master` suffix. Should the app later change several users' properties in one batch, it needs `phone:update:batch_users`, under the same restriction.

Next is the calling plan. Assigning one uses `phone:write:calling_plan`, and updating it uses `phone:update:calling_plan`. Unassigning has a different resource name, `phone:delete:users_calling_plan`. All three exist unsuffixed and with `:admin` or `:master`.

For the shared access setting, `phone:write:shared_setting` covers adding, `phone:update:shared_setting` covers updating and `phone:delete:shared_setting` covers deleting. Each is offered unsuffixed or with either suffix.

The last step reads the profile with `phone:read:user`, `phone:read:user:admin` or `phone:read:user:master`. Editing the profile would call for `phone:update:user`, `phone:update:user:admin` or `phone:update:user:master`.

The four onboarding steps produce this scope list:

```
phone:write:batch_users:admin
phone:write:calling_plan:admin
phone:write:shared_setting:admin
phone:read:user:admin
```

Three of these scopes also have an unsuffixed form. The batch scope on the first line is the one that does not.